A developer at a shipping conglomerate maintains a command-line script that two teams use to list Claude add-ons. He wonders whether the script must always name the organization, because the teams hold different kinds of key.

The Plugins API for Claude Enterprise organizations selects a linked organization through the `organization_id` query parameter on `GET` endpoints. When the parameter is omitted, the request reads the organization the key was created in. The first team's `read:plugins` key was created in its own organization, so a plain `GET /v1/organizations/plugins` returns that organization's plugins.

The second team's key has no organization of its own. No default exists for it, and it must pass `organization_id` on every request:

```
GET /v1/organizations/plugins?organization_id={organization_id}
```

He makes the organization an optional argument for the first team and a required one for the second. The value is the organization UUID from claude.ai's settings or its `org_`-prefixed form.